The status field for Claude Opus 4.7 reads "Active (legacy)." Developers can keep sending requests to the model, even though Claude Opus 5.6 has become the current Opus model. Its retirement commitment is stated as "not sooner than April 16, 2027," exactly one year after its release on April 16, 2026. That wording sets the earliest possible retirement day and does not announce a fixed shutdown date.